**Keeping a follow-up query alive after a failed run**

When a script chains two Claude Agent SDK queries and the second never starts after the first fails, look for a missing error handler. Receiving an error result is not the end of the matter: an exception follows it out of the loop. Catching that exception lets the next call, whether it continues or resumes the session, go ahead. This is the behavior of a single-shot `query()`, which throws in TypeScript (use `try`/`catch`) and raises in Python (use `try`/`except`) once the error result has been yielded.

```typescript
try {
  for await (const message of query({
    prompt: "Analyze the auth module",
    options: { allowedTools: ["Read", "Glob", "Grep"] }
  })) {
    if (message.type === "result" && message.subtype === "success") {
      console.log(message.result);
    }
  }
} catch (error) {
  console.error(`Session ended with an error: ${error}`);
}
// The follow-up query() placed here still runs
```